**Steps that need a person in claude.ai**

When a catering company closes a seasonal branch, its operations developer wants one teardown script: unlink the branch's Slack workspace, remove its configuration package, and lower what it may spend on Claude.

The Claude Tag API (beta, Claude Enterprise organizations only) manages Claude Tag in Slack, but those three steps aren't part of it. Some tasks stay in claude.ai, including these:

- Connecting or disconnecting a Slack workspace or Enterprise Grid
- Changing the organization's Slack defaults, on the **Slack** page in Claude Tag settings
- Deleting a Claude Tag Bundle
- Managing Claude Tag spend limits
- Changing any Claude Tag setting that isn't one of the API's six settings

The list isn't exhaustive. In the teardown runbook, disconnecting the workspace, deleting the Bundle and adjusting the spend limit should be written as manual steps done in claude.ai.